Which OAuth flow a Zoom integration should use depends on the type of app. Backend automation calls for Server-to-Server OAuth, while an app that faces users calls for User OAuth with PKCE. That guidance comes from step three, "Set up authentication", of the Quick Start Path in `build-zoom-rest-api-app`, the Zoom REST API reference skill that ships in the partner-built Zoom plugin within Anthropic's knowledge-work-plugins GitHub repository. Details of the flows are in its `concepts/authentication-flows.md` file.